Once Anthropic's human review is disabled for a Workspace, reviewing flagged requests becomes the organization's job. For the Workspace in question, those requests can arrive only in External Storage set as `transcripts_storage`. A call to the Claude API's beta Create Workspace endpoint that would leave `human_review` disabled without that storage in place is therefore rejected. Both settings belong to `inference_data_privacy`, available with the `efs-2026-10-01` beta header value. The rejection comes back with status 400, and its `error.details.error_code` is `transcripts_storage_required`.